# Troubleshooting guide: where the Zoom REST API skill sends each problem

The partner-built Zoom plugin for Claude, in Anthropic's knowledge-work-plugins repository, includes a Zoom REST API reference skill called `build-zoom-rest-api-app`. Several of its triggers, the phrases listed in its front matter, are error messages: "invalid access token", "does not contain scopes" and "access token is expired". Others are API terms such as "server-to-server oauth", "account_credentials", "webhook verification", "crc" and "download_url".

Whatever the symptom, the skill says to begin with the preflight checks in its 5-Minute Runbook, `RUNBOOK.md`. After that, the route depends on what went wrong.

| Symptom | Document to open |
|---|---|
| 401 Unauthorized | Authentication Flows, checking token expiry and scopes |
| 429 Too Many Requests | Rate Limiting Strategy |
| Token or scope failure | Token + Scope Playbook |
| Webhooks not arriving | Webhook Server example |

**If the failure is a 401**, the two things to check have matching fields in the token response. The skill's sample Server-to-Server OAuth response holds `access_token`, `token_type` with the value `bearer`, `expires_in` with the value 3600, and `scope`, a space-separated list shown as `meeting:read meeting:write user:read`.

**If webhooks, Zoom's event notifications, are missing**, the Webhook Server example (`examples/webhook-server.md`) is an Express.js server that includes CRC validation. It is one of two examples that the skill offers for event-driven integrations. The other is the Recording Pipeline (`examples/recording-pipeline.md`), which downloads recordings automatically in response to webhook events.